**How Claude Code cleans and omits `vcs.*` values**

The `vcs.*` attributes identify a session's repository in Claude Code's OpenTelemetry exports (v2.1.269 or later, with `OTEL_METRICS_INCLUDE_REPOSITORY=true`). Their values are lowercased, and credentials, query strings, and fragments from the remote URL never appear in them. Claude Code omits the attributes in three situations: the session has no `origin` remote, the remote isn't URL-shaped, or the only enclosing repository is the user's home directory.